# What a content mode controls in Claude tracing

Content mode is a per-destination and per-client setting in OpenTelemetry tracing for the Claude API. Its job is to determine whether a span, meaning one step in a trace, carries the model's prompts and responses. Every destination that receives traces from the API has its own content mode, picked in the Console while you add that destination. Every Anthropic SDK client has one as well, chosen in the SDK's configuration. The two modes are Metadata only and Full content.